The Product Tracking Skills plugin, available in the Claude plugin marketplace, installs two kinds of components. The first is a set of seven skills, each invoked as a slash command. The second is a single tracking watchdog agent that runs in the background. Together they are meant to take a product from no analytics instrumentation to fully instrumented.